Missing dependencies for Bash sandboxing do not always stop Claude Code from starting. There is a kind of session in which it can launch without them and then execute commands with no sandbox, so the limits an organization set in its sandboxing policy aren't applied to those commands. Administrators listing the gaps in their policy should include this case, which arises in an Anthropic-hosted environment and is referred to as an Anthropic-hosted session.